**Why does my Claude Agent SDK app show text in big chunks instead of word by word?**

*I just built my first agent, and nothing appears for a while, then a whole paragraph lands at once. Did I break something?*

Nothing is broken; that is the default. The Claude Agent SDK waits until Claude has finished generating a content block, meaning one piece of the response such as a text block or a tool call. It then yields that block as one complete `AssistantMessage`, once for each non-empty block. To receive text and tool calls incrementally while they are being generated, turn on partial message streaming. In Python, set `include_partial_messages` to `True` in your options. In TypeScript, set `includePartialMessages` to `true`.